**Q: I ran `/clear` in Claude Code and then realized I still needed that conversation. I never saved anything. Is it gone?**

It's still there. Claude Code saves sessions continuously to local transcript files as you work, so there is no save step to forget. A session, which is a saved conversation tied to a project directory, remains available both after you exit and after you run `/clear`.

To return to it from inside your active session, run `/resume`, which switches to a different session. From your shell, this command opens the session picker:

```bash
claude --resume
```